**Our agent shortens old tool results to save space. It's on Claude Sonnet 5.5 with `"between_tools"`. What do I do with the thinking blocks after a change like that?**

Shortening an old result edits the history, and Claude Sonnet 5.5 checks that the conversation before each replayed thinking block is unchanged. With the `"between_tools"` thinking type you cannot ask the Claude API to discard failing blocks: `drop_block` needs `block_binding`, and sending `block_binding` with `"between_tools"` returns a 400.

That leaves two approaches in your own harness. One is to keep the conversation append-only, adding new messages and never changing earlier ones. The other is to make the edit and strip the thinking blocks from the edited turn onward. If you shorten turn 4 of 10, remove the thinking blocks in turns 4 through 10.